**Q: So I've got a scenario dropdown thing in my DCF, and when I flip it the combined column just sits there with the same numbers. Any idea where to start?**

That cell is the case selector, and the column that should respond is the consolidation column. The dcf-model skill's troubleshooting guide in Anthropic's anthropics/financial-services repository covers a consolidation column that does not update when switching scenarios. Start by verifying that the case selector cell contains 1, 2, or 3. Next, check that the INDEX/OFFSET formulas reference the correct row range and the correct selector cell. Then make sure the selector is referenced with an absolute reference, the form with dollar signs, for which the guide's example is `$B$6`.